Priya maintains an internal research assistant whose agents save notes over time. One morning a note looks different from what she remembers, and she wants the history of changes in the store rather than its current contents. Her team reaches Claude through Amazon Bedrock.

The beta List Memory Versions endpoint of the Claude API returns that history. A memory store holds an agent's memories, and each memory version records one change to a memory. On Amazon Bedrock, Priya sends a GET request to this URL:

```
https://bedrock.$AWS_REGION.amazonaws.com/anthropic/v1/memory_stores/$MEMORY_STORE_ID/memory_versions
```

Two values must be filled in. Her AWS region becomes part of the host name, between `bedrock.` and `.amazonaws.com`. The ID of the store, a `memstore_...` value, sits in the path just before `/memory_versions`. The versions on each page come back newest first.